Two mistakes are easy when budgeting a Claude Managed Agents (beta) session. One is writing dollars: the amount is a string in cents, so `"25"` means 25 cents and $25.00 is `"2500"`. The other is waiting, since a budget can't be added once the session has been created. In C#, a $5 budget is passed to `client.Beta.Sessions.Create` through `Budget` and its `MaxListCost`.

```csharp
var session = await client.Beta.Sessions.Create(new()
{
    Agent = agent.ID,
    EnvironmentID = environment.ID,
    Budget = new() { MaxListCost = new() { Amount = "500", Currency = "USD" } }, // $5
});
```